Every month, a property-management firm's agent types utility meter readings into an old desktop program, driven by Claude's computer use toolset. After the move to a machine with a much larger monitor, each screenshot the app returns fails with a validation error. The developer is puzzled, because equally large photos in ordinary Messages API requests were accepted and scaled down.

Screenshots and zoom images returned to the computer use and browser use toolsets are an exception to Claude's automatic resizing. When an image inside a `tool_result` (the block that carries a tool's output back to Claude) exceeds the model's limits, the API rejects it instead of shrinking it.

The fix has two halves. The application resizes each screenshot or zoom image to fit the model's limits before returning it. It then scales the coordinates Claude returns back up to the screen's dimensions before clicking.